Noor is a freelance data analyst with a Claude Console account and an API key. She installs Claude Desktop on her own laptop and wants to use it with that API account, though she has no administrator and no profile to deploy.

She needs no setup from anyone. On a device that has no Claude Desktop configuration, the standard sign-in screen in version 3.1623.1 or later carries a link to a screen titled **Use your Claude API account**. From there she has two choices: click **Sign in with Claude Console**, or enter an API key.

The option wouldn't appear on a client's managed laptop where an MDM profile, a registry policy, or the root-owned configuration file on Linux manages the Claude Desktop configuration.